The deal-team-summary skill, part of Anthropic's corporate-legal plugin in the anthropics/claude-for-legal repository, lists the requests that should trigger it. Its description names four example phrases: "brief the deal team", "what's the state of diligence", "summarize findings for [audience]" and "deal update". The skill is also meant to run on the briefing cadence, the regular schedule on which the deal team receives diligence briefs.